When a test case in a Claude app eval runs past its total time limit, two things are within the runner's power: reclaiming the slot and stopping retries. Aborting the request already sent is not, which means that call may continue in the background afterward. As for the record, entering a zero would be wrong; a case ended by the per-case wall-clock ceiling is failed and marked as a timeout.